**I'm new at our agency and just got the MGT Quoting plugin for Claude. Do I need to work out a business's classification myself before starting, and does it only handle certain MGT products?**

You don't need to classify the business yourself. With MGT Quoting, you describe the business in plain language, and Claude takes on the classification. Claude then checks the business against MGT's appetite and builds the quote together with you in the conversation. As for product coverage, the plugin's Claude marketplace listing says it covers all products you can quote through the MGT platform, so by that account the range matches what you are already able to quote there.